**Async references: written by the API, read by Claude**

The reference for an async tool call is a short label that the Claude Messages API places in the text that it adds to results. Every call that the application answers with `status: "running"` gets one. Claude is its only user. It is a different value from the call's `id`, and the application has no part in handling it: code neither sends the reference in a request nor parses it from a response.